In Anthropic's guide "The AI Investment Firm", Claude handles three kinds of document for a middle-office operations team: notices, confirms (trade confirmations) and portfolio-company reporting packs. It turns them into structured terms, checks those against the firm's records, and flags mismatches for the team. The guide groups this with comparing broker and administrator statements against internal numbers.